The morning-report run in Claude for Manufacturing, Anthropic's plugin for plant work, is written to be idempotent. Running it again for the same production day rewrites that day's report rather than appending a second one. The plugin's scheduling document assumes someone will re-run it, either after a late export lands or because the first run was mistrusted, and holds that two reports for one day is worse than one because the meeting then argues about which is right.